**Porting note: taking EFS storage code from Python to another Claude SDK**

Suppose a platform's Admin API scripts for Enterprise Frontier Safeguards (EFS) began in Python and are being rewritten. Two operations on customer-held buckets contain names that change with the language.

**Listing buckets.** The Admin API term for a registered bucket is External Storage. The Python original, which lives under the client's `beta` namespace, reads:

```python
import anthropic

client = anthropic.Anthropic()

storages = client.beta.organization.external_storage.list(
    user_profile_ids=["uprof_011CZkZCu8hGbp5mYRQgUmz9"],
)

for storage in storages:
    print(storage.id)
```

TypeScript and Ruby keep `user_profile_ids` unchanged. Go writes `UserProfileIDs` and C# writes `UserProfileIds`, a difference of one letter's case. PHP uses `userProfileIDs`. Java calls the method `.addUserProfileId()`, Rust calls `.user_profile_ids()`, and the CLI takes `--user-profile-id`.

**Attaching a bucket.** Turning on EFS in a workspace already linked to a customer's user profile involves two storage fields:

| API field | Java, PHP | C#, Go |
|---|---|---|
| `transcripts_storage` | `transcriptsStorage` | `TranscriptsStorage` |
| `safeguards_storage` | `safeguardsStorage` | `SafeguardsStorage` |

The behavior has to survive the port along with the names. Both fields point at the same bucket, and the request that sets them also turns off Anthropic Human Review, so the rewrite must keep these changes in one request. The handling of `baa_confirmation_required` carries over too. That response means the platform should create a new linked workspace in the Claude Console instead of continuing with the existing one.